**Gluing the sample handler to my web route: inputs and outputs?**

*I have an async Python server and want to plug in Anthropic's sample webhook handler for self-hosted Claude Managed Agents workers (beta). What does my route pass in, and what comes back?*

The sample is a coroutine with this signature:

```python
async def handle(raw: bytes, headers: dict[str, str]) -> tuple[dict[str, str], int]:
```

Your route supplies two arguments. `raw` is the request body as bytes, and `headers` is a dictionary that maps header names to values, both strings. The function returns a pair: a response body as a string dictionary, then an HTTP status code as an integer. A delivery whose queued work finishes, for example, yields `{"status": "ok"}, 200`. Your route awaits `handle()` and sends that body and status as the HTTP response.